**Hunting for a search call that does not exist**

An engineer at a ski-resort ticketing company spends a morning looking for a way to send an event's activity ID and get back proof that the event was logged. She assumes some lookup step must translate the ID first.

No such step exists. The inclusion endpoint of the Access Transparency transparency log (beta, served through the Compliance API) has no lookup by activity ID. It works by position in the log. When the Activity Feed serves an event, the event includes `transparency_log_leaf_index`, and that number is what `leaf_index` expects. An event served with position 41 leads to this request:

```text
GET /v1/compliance/transparency_log/inclusion?leaf_index=41
```

Because the index arrives on the event itself, she already holds it. Her code only needs to read that field from the event it fetched and pass it along.